**API key settings that disable Claude.ai features in Claude Code**

`ANTHROPIC_API_KEY`, `apiKeyHelper` and `ANTHROPIC_AUTH_TOKEN` each switch off a group of Claude Code features when set, a behavior in place since version 2.1.139. The affected features are Remote Control, the `/schedule` command, claude.ai MCP connectors and notification preferences. Having a Claude.ai login as well does not change this: the features stay disabled even if that login exists. Unsetting the API key makes them usable again.